Marisol maintains a Python agent on the Claude API. One of its tools returns a huge claims ledger, while the others return a few lines each. Wiping every old tool result would lose small facts the agent still needs.

Client-side pruning lets her choose by size, whereas server-side context editing swaps a whole result for a generic placeholder. Results under 2,000 characters pass through unchanged, and bulky ones collapse to one line:

```python
import copy

def keep_extract(content):
    if len(content) < 2000:
        return content
    rows = content.count("\n")
    return f"[claims ledger: {rows:,} rows reviewed; full listing dropped after use]"

def prune_tool_results(messages, summarize):
    pruned = copy.deepcopy(messages)
    for m in pruned:
        if m["role"] == "user" and isinstance(m["content"], list):
            for block in m["content"]:
                if block.get("type") == "tool_result":
                    block["content"] = summarize(block["content"])
    return pruned
```

She calls `prune_tool_results(messages, keep_extract)`. On models that run a preserved thinking check, collapsing an earlier tool result invalidates every later thinking block, and the next request can be rejected. On those models she should use server-side edits or drop the affected thinking blocks.